A plant geneticist keeps getting textbook-level replies from an AI that ignore her organism and her methods. She has started keeping a text file of background to paste in at the start of every conversation.

Claude Academy's AI Fluency for Scientists (beta) course explains the symptom: AIs tend to give generic answers unless they have context about your work. Its "Give AI the context and goals it needs" section shows what an AI needs to know to be helpful and how to make that context persist between sessions, ending with an AI that knows her research, methods and goals.

The course puts a step before that one. In "Lay the groundwork," it advises planning how you will collaborate with the AI and deciding what data you feel comfortable sharing with it before you give it your work.